**Keeping a latency test affordable**

Trying every combination of Claude API latency levers against an eval costs more than a reasonable budget allows, so the field has to shrink first. One way to do this is to switch on permanently whatever improves latency and cost with no downside, drop whatever doesn't suit the product, slows it down or misses the accuracy bar, and cross only the uncertain levers with each other. The always-on levers become the baseline that the combined test starts from. This three-way sort into clear wins, ruled out and needs testing is the method of the Claude Cookbook's latency optimization guide (November 2, 2026).